**Is the API for tagging claude.ai projects generally available yet?**

*I want our systems to label claude.ai projects with cost centers. Is that API GA, and which plans get it?*

It's in beta, and it's for eligible Claude Enterprise organizations. The feature is called project tags: labels such as `cost_code` set to `CC-4410` that you put on a claude.ai project so reports can group Claude Enterprise usage and cost by that code. Your systems set them through the Admin API, under the beta header `ce-project-tags-2026-10-09`.

If yours is a Claude Console organization, project tags aren't the tool. Break down cost by workspace with the Usage and Cost Analytics API there.